Priya keeps the books for a chain of three bakeries, and at month end she has to show that the balances in her ledger agree with outside records. She wants a structured method she can use inside Claude Code.

The finance plugin in Anthropic's GitHub repository anthropics/knowledge-work-plugins includes a reconciliation skill, at finance/skills/reconciliation/SKILL.md. It reconciles accounts by comparing general ledger (GL) balances to subledgers, bank statements or third-party data. Its argument hint is `<account> [period]`, so Priya names the account and the period. She installs the plugin like this:

```bash
claude plugin marketplace add anthropics/knowledge-work-plugins
claude plugin install finance@knowledge-work-plugins
```

The skill states that it assists with reconciliation workflows but does not provide financial advice. It also says all reconciliations should be reviewed by qualified financial professionals before sign-off, so Priya's work still goes to a qualified reviewer.